**Q: The Zoom plugin's rest-api skill has both a quality-management.md reference and an examples folder. If I just need the exact path of an endpoint, which one should I trust?**

Use quality-management.md. That file, in the Zoom plugin of Anthropic's knowledge-work-plugins repository, says that its methods and paths for the Zoom Quality Management API are generated from the official Zoom API Hub `paths` object, and that it is meant for endpoint discovery and inventory. It gives the `../examples/` folder a different job: orchestration patterns. The file states that the examples are not the canonical source of path names, so a path such as `/qm/evaluation/{evaluationId}` should be taken from the reference.